**Briefing: what to watch after a fold or merge in the single-agent-loop-kit**

Anthropic's single-agent-loop-kit changes a multi-agent system in three ways. A merge combines subagents that always run together, a fold turns a subagent into a skill and tools in the main agent, and an as-tool change keeps a subagent but calls it as a tool. During the baseline step, Claude fills a "Break map" table in `PLAN.md` with the tasks, or "none", that would notice eight breaks beyond the dropped handoff: lost rule, shortcut, wrong pick, unwanted write, lost thread, unhappy path, cost creep and route drift.

**After a fold or merge**
- *Shortcut:* the main agent answers from a tool it now holds, where a specialist gathered more. A plain task in each neighbouring domain, graded on a fact only the full lookup supplies, notices it with two or more reps.
- *Unwanted write:* the main agent can change things only a specialist could. Every task lists its expected writes and the grader fails any other; the `compare.py` script also lists tasks whose writes changed.
- *Lost thread:* a specialist used to carry a conversation across turns. Each domain that takes more than one turn gets a multi-turn task, graded at the end.

**After a fold or as-tool change**
- *Wrong pick:* the main agent reaches for the wrong skill or tool, or none. One plain task per domain, plus a few asks loose enough to belong to two, are graded on the outcome.

**After any change, with no task**
- *Cost creep* is tracked through input tokens per task and the by-agent table in `compare.py`.
- *Route drift* is read from "Paths that changed" in `compare.py`.

Only rows that apply need a task, and checks on which agent or tool ran should not fill gaps, since they break at the next change.